`client.Organization.Plugins.Versions.New` and `client.Organization.Plugins.Versions.List` in the Anthropic Go SDK share the path /v1/organizations/plugins/{plugin_id}/versions. `New` sends POST with an `anthropic.OrganizationPluginVersionNewParams` body to create a plugin version and returns `*anthropic.PluginVersion`. `List` sends GET with an `anthropic.OrganizationPluginVersionListParams` query and returns `*pagination.PageCursor[anthropic.PluginVersion]`. Both take the plugin ID string right after the context.

```go
client.Organization.Plugins.Versions.New(ctx context.Context, pluginID string, body anthropic.OrganizationPluginVersionNewParams) (*anthropic.PluginVersion, error)
client.Organization.Plugins.Versions.List(ctx context.Context, pluginID string, query anthropic.OrganizationPluginVersionListParams) (*pagination.PageCursor[anthropic.PluginVersion], error)
```